Because sending a cease-and-desist letter starts a fight, as the README of Anthropic's claude-for-legal IP Counsel Plugin puts it, the plugin leaves the send decision with an approver. The software's part stops at producing a draft and showing the matching approval matrix entry; after that it holds until the approver acts, and it never sends the letter on its own. The skill that works this way is `/ip-legal:cease-desist`.